# Decision guide: which `Implementation` field carries which information

In Model Context Protocol schema 2026-07-28, the `Implementation` interface describes an MCP implementation. Use the questions below to place each piece of identifying information.

**Is the value for code to work with?** Put it in `name`, which is intended for programmatic or logical use. Keep it presentable, because `name` doubles as the fallback label when `title` is absent, and past specs treated it as a display name.

**Is it a label that an end user will read?** Use the optional `title`. It is optimized for UI contexts and should make sense to readers unfamiliar with domain-specific terminology.

**What should appear when no `title` was supplied?** Display `name`. Tools are the exception: for a `Tool`, a present `annotations.title` should be preferred over `name`.

**Does it explain what the implementation does?** That belongs in the optional `description`, a human-readable text that either side of the connection can use to give context about its purpose and capabilities. A server might describe the types of resources or tools it provides. A client might describe its intended use case.

**Is it an image for the interface?** Add it to the optional `icons` array of sized `Icon` objects, and pick the format by how much support clients owe it:

| MIME type | Obligation for clients that render icons |
|---|---|
| `image/png` | MUST |
| `image/jpeg`, `image/jpg` | MUST |
| `image/svg+xml` | SHOULD (scalable, requires security precautions) |
| `image/webp` | SHOULD |

PNG and JPEG are the formats that every conforming icon-rendering client handles, while SVG and WebP support is recommended but not mandatory.